`coordinator` is the one value of `type` that Amazon Bedrock accepts in the `multiagent` block of a Claude Managed Agents agent definition (beta). That block is where an agent is set up to work with other agents. Bedrock does not offer the `multiagent_20261001` type, which elsewhere lets an agent combine subagents, dynamic workflows and an advisor. Advisor models, which a session's primary thread consults mid-turn for guidance, are not available on Bedrock either.